`tls handshake failed` needs no action when a Claude Enterprise MCP tunnel proxy logs it once during a reconnect, because that single line is expected. A line for each request is different: Anthropic is rejecting the proxy's certificate. Check all four possible causes:

* The certificate authority (CA) isn't active on the tunnel.
* The route name contains an underscore.
* The server certificate has expired.
* Your own certificate misses a requirement.